# Why a `ProxyCommand` can see a different environment in Claude Desktop

An SSH `ProxyCommand` names a program that carries the connection to a remote machine. On macOS and Linux, the same `ProxyCommand` can succeed when you type `ssh` in a terminal and fail when Claude Desktop opens an SSH session. One reason is the environment: the command may need a variable that your login shell doesn't export at the time Desktop starts. Exporting the variable in a shell startup file, for example `~/.zshrc`, and then quitting and reopening Desktop supplies it.

A related case involves finding the program itself. Desktop reports `Proxy program not found` or `Install <host>’s proxy program, or fix its path`. Two remedies exist: write the program's full path into the `ProxyCommand`, or export a `PATH` that contains the folder where the program lives.

AWS credentials follow a special rule. If your shell exports any of `AWS_SESSION_TOKEN`, `AWS_SECURITY_TOKEN`, or `AWS_CREDENTIAL_EXPIRATION`, the `ProxyCommand` receives neither the shell's AWS credentials nor `AWS_REGION` nor `AWS_PROFILE`. The AWS CLI then fails with `You must specify a region` or `Unable to locate credentials`.

The remedy for the AWS errors is to name a profile directly, by adding `--profile` to the `aws` command inside the `ProxyCommand`. That profile, defined in `~/.aws/config`, has two requirements. It must set a region, and it must obtain credentials without asking you for input, as `credential_process` can do.